For a workspace on Claude Platform on AWS, attaching a customer-managed key starts a record of Anthropic personnel access to covered data that can't be turned off later. Turning on Enterprise Frontier Safeguards (EFS, beta) for the workspace does the same. The feature is called Access Transparency, and a company unsure where it is already on should ask its Anthropic account team. If the company offers EFS to customers, the organization that carries their traffic has different rules.